**Pinning your own MCP tunnel images: Helm and Docker Compose compared**

After adding a TLS-intercepting forward proxy's certificate authority (CA) to the images of a Claude Enterprise MCP tunnel, you must tell the deployment to use your builds. Both deployment methods identify an image by its repository and digest. Only the place where you write them differs.

The stack has two images that you may need to pin. `tunnel-gateway` carries the setup component together with `mcp-proxy`, the stack's own proxy, and `tunnel-client` is the tunnel client. Change the setting only for an image that you built.

| | Helm | Docker Compose |
| --- | --- | --- |
| File | `values.yaml` | `.env` |
| `tunnel-gateway` | `gateway.image` | `PROXY_IMAGE` |
| `tunnel-client` | `tunnel.client.image` | `TUNNEL_CLIENT_IMAGE` |
| Format | separate `repository` and `digest` keys | `<repository>@<digest>` |
| Registry access | pull Secret listed under `imagePullSecrets` | sign-in to your registry on each host |

On Helm, merge the settings into the `gateway` and `tunnel` keys that the file already has:

```yaml
gateway:
  image:
    repository: registry.example.corp/tunnel-gateway
    digest: <digest>
tunnel:
  client:
    image:
      repository: registry.example.corp/tunnel-client
      digest: <digest>
```

The pull Secret has to exist before you deploy. Render the chart and confirm that the images show your digests.

If this install's files aren't written yet, simply record each image's repository and digest for later.

Under either method, the pinned images are your own builds, which Anthropic hasn't signed. A cosign check covers the published images that they started from and nothing beyond that, and it falls to you to keep your builds current.